The session link for the Claude Managed Agents Console is given in the launch-your-agent skill's CMA API reference as:

```
…/workspaces/<workspace>/sessions/<SESSION_ID>
```

It uses the same pattern as the agent link on platform.claude.com, with a `sessions` segment followed by the session's id. The reference does not mark it as confirmed. It says to confirm the link on first click and, if the page returns a 404, to fall back to the sessions list.